# Maintainer's note: versions and dates to check in a team guide for Claude Code

Several Claude Code behaviors depend on the installed version or on a date. A team guide should state each condition.

**v2.1.296 or later: whole-file reads.** The Read tool, which opens files for Claude, has default size limits. When you ask for an entire large text file, Claude can pass `allow_large: true` and read beyond those limits in one call. It can do so only when the context window has room.

**v2.1.346 or later: partial notebook reads.** Read normally returns all the cells of an `.ipynb` Jupyter notebook with their outputs. A notebook whose cells add up to more than 256 KB, or to more than the token limit of a Read call, produces an error instead. On this version or newer, Claude can then fetch a range of cells using `offset` and `limit`. A separate ceiling applies to file size: Read refuses a notebook over 100 MB.

**December 7, 2026: Claude-drafted feedback.** On that date the feature was removed, and so were its SendFeedback tool, its draft cards, and the `/feedback` queue. Delete any instructions that refer to them. The replacement instruction is short: run `/feedback` at the Claude Code prompt and write the report yourself.

**30 days since the last save: leftover drafts.** Drafts that were never sent are JSON files in this directory:

```text
~/.claude/feedback/drafts/
```

Automatic cleanup can remove one after 30 days have passed since its last save, and earlier when `cleanupPeriodDays` is set to a shorter period. Anyone who wants a draft's text should copy it out before then.